# Worked example: a prompt link that the VS Code extension refuses

A developer builds an internal page with links that open the Claude Code VS Code extension and carry a prompt. The links use this address:

```
vscode://anthropic.claude-code/open
```

After updating to version 2.1.333, released on November 30, 2026, one link stops working while the rest still open.

**Step 1: measure the prompt.** The failing link carries about 6,200 characters. Version 2.1.333 changed these links to refuse prompts over 5,000 characters. The other links hold a few hundred characters each, which explains why they still work. She cuts the long prompt to 4,800 characters, which is under the limit.

**Step 2: understand the quiet output log.** While investigating, she opened the extension's output log and saw none of Claude Code's debug lines after start-up. That is also a 2.1.333 change: once start-up is over, the log shows those lines only at log level Debug. To see them, she needs the log level at Debug.

**Step 3: export the conversation.** She wants to share the session and had turned off the built-in verbs mod. A mod is an extension that hooks into Claude Code, and this one ships built in. The same release made the verbs mod also run in IDE extensions, Desktop, the SDK and `-p`, and it made turning the mod off apply to conversations exported from VS Code. Her export therefore follows her choice.